**No chats are attached to this project at all, yet the Compliance API still refuses to delete it with a 409 Conflict. What else could cause that?**

Attached chats are the cause for a classic project. If yours is in the new projects experience, look at its sessions. The Delete project endpoint of the Compliance API (available to Claude Enterprise organizations only) answers 409 Conflict when the project has a session that blocks the delete, for example the session of a thread connected to the project owner's computer. Session count can also be the reason: a project with more than 5,000 sessions can be refused with the same status. When a blocking session triggers the 409, the call deletes nothing.